A project manager has connected several work apps to Claude. He opens a shared board to plan next quarter and asks Claude to arrange his team's current projects, expecting it to pull them from those apps. The details he had in mind don't show up.

He has met a limitation of Claude Whiteboards, which is in beta on Pro, Max, Ultra, Team, and Enterprise plans. At launch, Claude works from what's on the board and doesn't use context from your connected apps.

The practical step is to put the information on the board. He can type the projects, dictate them with the microphone next to the send button, or sketch them, and he can add pictures and videos. With the projects on the board, he can ask Claude to regroup them by theme or turn them into a timeline.